An OAuth client secret that comes from a different client than the configured OAuth client ID is the mismatch to look for in one Claude Desktop on 3P failure. Browser-based in-app Google sign-in uses that OAuth client to reach Claude Models on Google Cloud (Anthropic managed), the Anthropic-operated Claude API billed through Google Cloud. An administrator should confirm that the ID and the secret are from the same client whenever the app reports `Token exchange failed`.